**Need a checklist for on-call: self-hosted Claude Managed Agents on `bedrock`, someone saves an agent and gets `model is not supported`. What do we look at?**

The error says that the server hasn't found the model, and on Amazon Bedrock there are two causes to check.

1. **The server can't read the model list.** Check the list permissions and the `inference.list_models` setting. To use the model without the list, add a model entry and set its `effort_default`.
2. **Bedrock lists the model under another ID.** For example, the model has no inference profile whose ID starts with your `model_id_prefix`. Map the model ID.

If the fix changes a setting, restart the servers, then try saving the agent again.